**We A/B test by toggling `fallbacks` randomly per API call. Some of that traffic uses message threads. Safe?**

Randomize per thread instead. When the Claude API's server-side fallback beta is used with message threads, `fallbacks` has to be present on every request in a thread or absent from all of them. Decide when the thread starts and stay consistent.

Two behaviors will affect your measurements. A turn that a fallback model wrote isn't stored in the thread, so don't expect to find it there afterward. The API might also skip a fallback model on thread requests, which means a model you named won't necessarily get an attempt after a safety classifier refusal.